**How can I tell where my plugin's installs come from?**

*I'd like to know if people find us by browsing or some other way, how many who view the listing go on to install, and whether users are stuck on old releases.*

The **Usage** tab on your published plugin's page in the Claude directory developer portal has a group of figures for each question. **Reach** reports installs, active accounts, and retention, and it breaks installs out by surface and by where the install came from, such as the **Discover** tab. **Directory funnel** gives listing views, install clicks, and installs, so you can follow people from seeing the listing to installing. **Versions** shows the share of accounts on each version of the plugin.